# Threat model: blind spots of a browser and desktop agent

Scope: an agent using the beta browser and computer toolsets in Anthropic's Python or TypeScript SDK. The SDK runs the checks we configure. The browser, the desktop, the driver that operates them and the URL policy all come from us, since the SDK includes none of them. The driver may be a partner integration or our own code.

**Threat 1: a page loads that we never approved.**
Control: our URL policy, passed as `url_policy` (`urlPolicy` in TypeScript), which the SDK calls before each `navigate` to a URL.
Gap: only `navigate` reaches it. Requests that a page makes, redirects, and links Claude clicks all pass unseen.
Mitigation: intercept requests in the driver.

**Threat 2: a person approves a browser action on stale information.**
Control: `confirm`, the callable that approves or refuses each call.
Gap: the approval rests on the driver's last state report. The page can change afterward, and the SDK runs the call without looking at the page again.

**Threat 3: a desktop click does something with real effects.**
Control: `confirm` again.
Gap: it receives the tool and its input but not the screen, and those don't reveal what a click at a given point does.
Mitigation: choose which tools need approval according to the applications Claude can reach on the desktop.

**Threat 4: the browser uploads the wrong file or exposes a download path.**
Control: `file_policy` (`filePolicy`), which sets upload roots and download path exposure.
Gap: it is a browser option, and the computer class doesn't accept it.